Anthropic's `k12-lesson-differentiation` skill lists acceptable below-level scaffolds for English language arts. One is chunked reading with guided annotation cues, for example: "As you read this paragraph, mark: the main idea (circle), one piece of evidence (underline), one word you don't know (?)". Another is vocabulary support, meaning 3–5 pre-taught key terms defined in student-friendly language and available during reading and writing. Graphic organizers matched to the literacy task are also accepted.